**Will Claude Enterprise warn me before we run out of budget, or do I find out when people start complaining?**

You get warned first. Spend-threshold alerts in Claude Enterprise notify admins when spending reaches 75% and 90% of an org-level spend limit. The purpose is to leave you time to raise the cap before anyone is blocked in the middle of a task.

Pooled group budgets, where a group draws on one shared pool, follow a separate schedule. Their alerts go to billing admins at four points: 50%, 75%, 95% and 100% of the pool. Expect two warnings for the organization-wide limit and four for a pooled budget, with the last one marking a fully used pool.